A flag saying two machine-hours numbers disagree tells an estimator little unless it also says what differs between them. One number may include a finish pass the other lacks, or carry a different tool-change allowance. A feed may have been figured at nominal diameter, the revision may have changed, or the actuals may be a backflushed standard. Naming such causes is mandatory for each flagged variance in the hours ladder of quote-build, a skill in the Claude for Manufacturing plugin, which calls them drivers.